`server/discover` probing is optional but RECOMMENDED for a Model Context Protocol (MCP) stdio client that supports only modern protocol versions, the ones that use per-request metadata. Specification 2026-07-28 does not require such a client to probe. The probe is still worthwhile because, against a legacy server (one built on the `initialize` handshake), it yields a deterministic failure instead of letting the server process a request under legacy semantics.